# Glossary: terms for mid-conversation tool changes on the Claude API

These entries cover two betas, `inline-tools-2026-09-15` and `mcp-client-2026-09-15`.

**`tool_addition`.** A block placed in an appended `role: "system"` message to make a tool available. When it defines the tool by value, its `tool` field is `{"type": "tool_definition", "definition": {...}}`.

**`definition`.** The complete entry that would otherwise sit in the `tools` array: name, description and `input_schema`.

**`tool_removal`.** The block that withdraws a tool. It identifies the tool by reference.

**By value.** The message itself holds the definition. Use this form for a new tool, or for an existing tool whose description or schema has changed. During the beta it is unavailable for the computer use and browser use tools.

**By reference.** The message points at a tool declared elsewhere. A tool you already know about at the first request goes in `tools` with `defer_loading: true` and is shown later this way. The computer use and browser use tools are likewise declared in `tools` and added by reference.

**`defer_loading: true`.** Marks a tool as deferred. A tool defined by value can be deferred too, with the flag inside `definition`.

**`cache_control`.** A cache marker. For a tool defined by value, set it on the `tool_addition` block or in the definition, never in both places, and never on a deferred definition.

**`mcp_toolset`.** What `definition` can be for an MCP connector server when `mcp-client-2026-09-15` is sent together with `inline-tools-2026-09-15`. The connection details stay in `mcp_servers`.

**`mcp_tool_listing`.** Under `mcp-client-2026-09-15`, a response for which the API fetched tool lists opens with one such block per server fetched. Code that reads `content[0]` must step past them, yet they remain in the assistant message that is sent back.